# Decision Guide: Does the Remesh Connector for Claude Fit a Team's Research?

The Remesh connector appears in the Claude marketplace, where its listing says that it securely links a user's Remesh workspace. Four questions help a team judge whether it applies.

**Does the team have a Remesh subscription?** The connector requires one, so this condition comes first.

**Can the user's account reach the studies in question?** Access is permissioned through the Remesh account. A user sees only those workspaces and conversations that the account can access, and anything outside them stays out of view.

**Does the research suit Remesh's format?** Remesh runs structured conversations in which hundreds of real participants take part at once. Open-ended responses sit alongside polls, rankings, and audience segmentation. A team that wants both people's own words and poll numbers is working in the format that the platform describes.

**Which part of the work needs support?** The listing presents the connector as spanning the full research loop, so that users can design studies, recruit audiences, launch conversations, and explore results without leaving their workflow. A team with finished studies would look to the analysis and synthesis side. There, results can be explored by topic, by sentiment, by poll statistics, and by audience segment. Verbatim responses and findings can be drawn from a single study or from many, and assembled into summaries, briefs, and reports that, according to the listing, are grounded in what participants actually said.